Halfway through a long debugging session on a mobile game's save system, Tunde finds that Claude Code has stopped moving forward and is showing a one-line notice. He wonders whether his network dropped.

It didn't. The conversation reached its context limit, the most the session can hold. Claude Code reports this as a request error in one of two forms:

```
Context limit reached · /compact or /clear to continue
Context limit reached · /clear to continue
```

Each form names the commands that let the session continue, so Tunde reads the text after the dot. The first form gives him a choice between `/compact` and `/clear`. The second offers only `/clear`. The messages and commands apply in the Claude Code CLI, the Desktop app and cloud sessions alike.